**Q: I copied the link to the widget Claude made for me and sent it to my sister, but she can't open it. What setting am I missing?**

There isn't one to find. Custom widgets made with Claude for iOS can't be shared, either in the app or on the web. You can copy a widget's link, but that link opens only for you, which is why it fails for her. If your sister wants a similar widget, she can ask Claude to make her own in a chat. Custom widgets are in beta on the Pro, Max, and Ultra plans, so she needs one of those.